**Launching a guided scraper build or a complex collection workflow**

For a complex data collection workflow in Claude Code, a user can set a suite of 60+ MCP tools to work with a prompt like "Use Bright Data MCP to search and scrape results about" followed by a topic. Someone who wants a scraper instead can write something like "Build me a scraper for product listings on this site", which opens the guided scraper builder. Each of these prompts relies on the Bright Data plugin, listed in the Claude marketplace.